`freshness_category` is a `SKILL.md` field read by the legal-builder-hub plugin in Anthropic's claude-for-legal repository, and it accepts four values. `regulatory` covers rules, statutes and agency guidance, which move fast. `procedural` covers court rules, filing procedures and forms tied to procedure. `stylistic` covers house style, formatting templates and clause libraries. `stable` covers historical references, bar exam outlines and doctrinal primers that move on the scale of years. An unsure author should pick the narrower, faster-moving category.

```yaml
freshness_category: regulatory
```